To learn in how many separate sessions one plugin was invoked on one day, read `distinct_session_plugin_used_count` in the beta organization Analytics API of the Claude platform. Expect either a number or null, since aggregated rows for which a distinct count cannot be computed return null. The count of Cowork sessions sits in `BetaAnalyticsPluginCoworkMetrics`, and the count of Claude Code sessions sits in `BetaAnalyticsPluginClaudeCodeMetrics`.